**Worked Example: Pricing a Document Job with the Message Batches API**

In its October 8, 2024 announcement, Anthropic said the Message Batches API opens up large-scale data processing that had been less practical or cost-prohibitive. Its example was analyzing an entire corporate document repository, possibly millions of files, which becomes more economically viable with the batching discount. The calculation below applies the launch-day batch prices to a hypothetical job of that kind.

**Setup.** A batch could contain up to 10,000 queries and was processed within 24 hours, often much quicker. Suppose a full batch sends one query per file, and each query uses 2,000 input tokens and 500 output tokens. The batch totals 20 million input tokens and 5 million output tokens.

**Claude 3 Haiku.** Anthropic called it the fastest, most cost-effective model and priced batches at $0.125 per million input tokens and $0.625 per million output tokens. The cost is $2.50 plus $3.125, or $5.625.

**Claude 3.5 Sonnet.** Described by Anthropic as its most intelligent model to date, it cost $1.50 per million input tokens and $7.50 per million output tokens in batches. The total is $30.00 plus $37.50, or $67.50.

**Claude 3 Opus.** Anthropic's powerful model for complex tasks was priced at $7.50 for input and $37.50 for output per million batch tokens. The batch comes to $150.00 plus $187.50, or $337.50.

**Scaling up.** All three models were listed with a 200K context window. At one query per file, a repository of one million files would need 100 full batches, so each total above would be multiplied by 100.